**Decision guide: what to do after Claude Cowork drafts your first design spec**

Each option below fits a different need, and they can be combined.

**You write specs often and want your setup to persist.** Create a project from the working folder (the local folder that Claude reads from and writes to). Your spec template, instructions and memory remain attached to it.

**You want Claude to follow your own standards.** Customize a skill. The Design plugin's `/design-handoff` is only a starting point, and a task's work can also become a new skill: "Make what we've done in this task so far into a skill, or edit the /design-handoff skill with my feedback."

**People across functions need one place to read the spec.** Have Claude publish it as an artifact, which gives the team a single link. To refresh it, re-run the skill or schedule the refresh.

**The spec must reflect last night's thread by review time.** Use a scheduled task, either by asking Claude to create one or by opening Scheduled in the sidebar. One example runs on weekdays at 8am, re-reads #checkout-redesign and the project folder, re-runs `/design-handoff`, updates the spec file and lists the decisions that changed overnight.

**Every designer should produce specs in the same shape.** Share the customized `/design-handoff`. It holds your section order, your decision-log format and your contradiction flags, so reviewers can find their way around a spec whoever owns the project.

For readers of one spec, share the artifact. For authors of future specs, share the skill.